**Briefing: Tumblr Posts Skills - Automations.app**

Tumblr Posts Skills - Automations.app is a plugin in the Claude marketplace on claude.com, where its page offers an "Add to Claude" button. The listing describes the plugin as "14 practical Agent Skills for writing, formatting, tagging, planning and reviewing Tumblr posts, media, reblogs, community discussions and queue-ready editorial calendars." Each skill named on the page has its own identifier and a one-line description of its job.

Two of those skills show how the plugin covers both a blog's own posts and its exchanges with readers.

The first is `tumblr-blog-post-brief`, a planning skill. According to the listing, it plans a post specifically for Tumblr and organizes that plan around one audience, along with the creative purpose, the blog's identity, the format, the community context and the evidence.

The second is `tumblr-community-conversation`, a drafting skill for discussion. The listing says that it produces three kinds of text: useful community prompts, discussion starters, and responses to Tumblr asks. Two conditions are attached to that work. The asks that it answers are authorized ones, and the drafts keep respectful boundaries.

These two skills correspond to different items in the plugin's overall description. The brief skill serves the planning of posts, while the conversation skill serves community discussions. They are two of the 14 skills, and the summary also names formatting, tagging, media, reblogs and editorial calendars as areas that the plugin covers.